Before adding round-by-round rule changes to a trivia night host app, a developer writes a short summary for teammates: what the feature is, which models run it and how the platform classifies it.

The feature is mid-conversation system messages, which in the Messages API are `role: "system"` entries sent to `/v1/messages`. They are eligible for zero data retention, with restrictions that apply to Covered Models, and they are eligible for HIPAA readiness. As a request-shape capability of the Messages API, they flow through the standard inference path, and nothing is stored server-side after the response.

Only select models support them, and the list differs by platform. On the Claude API it includes Claude Haiku 5.5, Claude Sonnet 5.5 and Claude Opus 5.5. With an unsupported model, the developer can migrate to a supported one or use the top-level `system` field.